**Temp file needed before base64-encoding a downloaded PDF?**

*My Python service fetches PDFs over HTTP and I'd rather not write them to disk before calling Claude.*

Skip the temp file. A base64 PDF request to the Claude Messages API needs only the bytes, and you can encode them straight from the download:

```python
import base64
import httpx2

pdf_data = base64.standard_b64encode(
    httpx2.get(pdf_url, follow_redirects=True).content
).decode("utf-8")
```

Set `pdf_url` to the PDF's address. When the PDF does live on your machine, read it in binary mode instead:

```python
with open("document.pdf", "rb") as f:
    pdf_data = base64.standard_b64encode(f.read()).decode("utf-8")
```

Either way, `pdf_data` becomes the `data` value of a `document` block whose `source` has `"type": "base64"` and `"media_type": "application/pdf"`.